**Worked example: one review summary through Claude's Message Batches API in Java**

A developer has a live Messages API call that summarizes product reviews and wants an asynchronous batch version using the Java SDK and `claude-opus-5-6`.

She starts by auditing the live request. It streams its output, and a batch request can't set `stream`, so that setting goes. She confirms that it sets none of the other barred values, which are `speed`, `fallbacks` and `max_tokens: 0`, knowing that a builder method for an option does not make it valid in a batch. She also checks for async tools, meaning the wait tool or a `status` field on a `tool_result`, since batches exclude those. The request has none.

Next she creates the batch, importing `BatchCreateParams` and `MessageBatch` from `com.anthropic.models.messages.batches`, and polls once a minute:

```java
MessageBatch batch = client.messages().batches().create(BatchCreateParams.builder()
    .addRequest(BatchCreateParams.Request.builder()
        .customId("review-42")
        .params(BatchCreateParams.Request.Params.builder()
            .model("claude-opus-5-6")
            .maxTokens(16000L)
            .addUserMessage("Summarize this review: The kettle boils fast but the lid sticks.")
            .build())
        .build())
    .build());

while (!batch.processingStatus().equals(MessageBatch.ProcessingStatus.ENDED)) {
    Thread.sleep(60_000);
    batch = client.messages().batches().retrieve(batch.id());
}
System.out.println("Succeeded: " + batch.requestCounts().succeeded());
```

The returned `batch` exposes `id()` and `processingStatus()`, and each `retrieve` call refreshes it. Once the status is `ENDED`, she reads the text:

```java
try (StreamResponse<MessageBatchIndividualResponse> results =
        client.messages().batches().resultsStreaming(batch.id())) {
    results.stream().forEach(response ->
        response.result().succeeded().ifPresent(ok ->
            ok.message().content().forEach(block ->
                block.text().ifPresent(text -> System.out.println(text.text())))));
}
```

A succeeded result wraps a message, the message holds content blocks, and `block.text()` is present for text blocks. For a request that errored, the detail comes from `response.result().errored()` followed by `failed.error().error()`.